**Huge tool output in a Claude Managed Agents session**

*My agent sometimes runs a command that prints an enormous log. I figured anything past some limit gets cut off and lost. Should I add my own logic to save it?*

The overflow isn't lost. In Claude Managed Agents (beta), a tool output longer than 100,000 characters, roughly 25,000 tokens, is automatically written to a file in the sandbox where the agent works. In place of the whole output, the model gets a truncated preview along with the path of that file. When it needs the rest of your log, it can read the full content from that path.